Traffic reports, conversion reports, funnel reports and real-time reports from Google Analytics 4, abbreviated GA4, can be pulled into Claude, and tracking can be audited as well. The Claude marketplace listing credits this work to Markifact's Google Analytics MCP. That MCP is what the plugin called Google Analytics by Markifact uses for its reporting and auditing.